A developer at a landscaping company wants to pull logged phone calls and written notes out of HubSpot for a weekly report. She already reads contacts and deals through the API and is looking for a separate endpoint for activity records.

The HubSpot CRM API endpoint reference in the hubspot plugin of anthropics/claude-tag-plugins says she can reuse what she has. Calls, emails, meetings, notes and tasks, which HubSpot groups as engagements, are CRM objects, so they go through the generic v3 object endpoints:

```
GET  /crm/v3/objects/calls
GET  /crm/v3/objects/notes
POST /crm/v3/objects/tasks
```

These paths have the same shape as the ones for `contacts` or `deals`. A list request accepts `limit` (at most 100), `after`, and a comma-separated `properties` parameter, and a create request takes a body of `{properties, associations?}`.